Consider a web search turn on the Claude API that pauses twice. The second response does not include what the first one held, so a third request built from only the user message and the latest response drops the early work and can fail with a 400 error. The correct `messages` array lists the user message, the first paused response and then the second. This follows from how `pause_turn` continuations work: each returns just the newly produced content.